# Troubleshooting: a Managed Agents session does not seem to move

These entries apply to sessions in Claude Managed Agents (beta).

**An event I sent shows an empty `processed_at`.** The timestamp is set when an event finishes processing, so an empty value means your event is still queued behind earlier events. Empty is `null`, which appears as `None` in Python and Rust, `nil` in Ruby, `Optional.empty()` in Java and `time.Time{}` in Go. The field is spelled `processedAt` in Java and PHP, and `ProcessedAt` in C# and Go.

**Some of my events come back with the timestamp already set.** That is expected for `user.define_outcome`, `user.custom_tool_result` and `user.tool_result`. Unlike other events you send, those three are processed on receipt and echoed with `processed_at` populated.

**The session went idle and sending events does not restart it.** Look at `stop_reason.type` on the `session.status_idle` event, which signals that the agent has stopped to wait. A value of `budget_reached` means the tracked list cost hit the session's budget, and no event can lift that pause. Remove the budget, or set it higher than the consumed list cost. The amount is expressed in cents ("500" is $5). The paused work then restarts automatically.

**I raised the budget, but one workflow run is still paused.** On resuming, the session emits `workflow_run.status_running` once for every run that the budget paused. If an interrupt paused the run, the budget change does not affect it, and it remains paused.